A moderation-queue tool for a hobby forum shows its past bulk jobs from Claude's Message Batches API. The screen never gets past the first page, because the code waits for a `next_page` field that the response does not contain.

Claude API list endpoints do not all share one cursor scheme. Many use the `page` query parameter with a `next_page` response field. The Message Batches API, the Models API, and several Admin API endpoints work differently: they take `after_id` and `before_id` query parameters instead of `page`, and their responses return `has_more`, `first_id`, and `last_id` instead of `next_page`.

The forum tool needs to read those three response fields and send `after_id` or `before_id` for its batch list. Each endpoint's reference page gives its exact pagination fields, so the developer should check it before wiring up another list.